The process-letter skill in Anthropic's Investment Banking plugin (anthropics/financial-services on GitHub) organizes an initial process letter or indication of interest (IOI) instructions into six sections. Introduction gives a brief overview of the opportunity and the seller's objectives. Process Overview covers the timeline, key dates and expected number of rounds. IOI Requirements says what the initial indication should include. Submission Details states where to send it, the deadline date and time, and the format. Confidentiality Reminder refers to the non-disclosure agreement (NDA) and data room access. Contact Information lists banker contacts for questions.